**Q: Server log in Claude Code says `input schema would be rejected by the Anthropic API`, yet the tool is still there. Bug?**

No. Claude Code normally excludes an MCP tool whose input schema breaks the API's property-name or JSON Schema draft 2020-12 rules. The exclusion doesn't happen when feature flag fetching is on and the flags haven't arrived. In that state Claude receives the tool unmodified, and Claude Code records that line for it in the server's log. The API may still refuse the schema when a request is sent, so fix it on the server.

Check your version as well. Before Claude Code v2.1.328, tools with such schemas were also left in place when feature flag fetching was off.